**Error code `storage_verification_failed`**

`storage_verification_failed` appears in `error.details.error_code` of a 400 error from the Claude Admin API. It means a check failed while you were activating an External Storage, Anthropic's record of your bucket for customer-owned storage in Enterprise Frontier Safeguards (beta). The error lists the failures in `error.details.failed_checks`, each with a `message` telling you what to do. Follow them all, allow 10 minutes if the fix involved running the Terraform apply again, and resend the activate request. Where a `message` tells you to create new External Storage, activate that new record rather than the old one.